**My bubblewrap test came back non-zero on a Linux box meant for Claude Desktop Code sessions. Is that machine a lost cause?**

Not necessarily. Two of the causes are ones you can remove. The first is that user namespaces aren't allowed, for instance when `user.max_user_namespaces` is `0`; you can allow them. The second is AppArmor on Ubuntu 24.04 and later.

After fixing either one, sign in as a user who runs sessions and repeat the check:

```bash
bwrap --unshare-user --unshare-net --dev-bind / / /bin/true
echo $?
```

Keep `socat` uninstalled until every run exits with status 0. A third possible cause, SELinux confining the login, is handled differently: in that case you don't install `socat`.